Compliance Access Keys that carry `read:compliance_org_data` can call every `GET` endpoint of the Claude Enterprise Plugins API, so no second key is needed to read plugins. The scope is the Compliance API's permission for effective settings and for organization metadata: names, types, roles and groups. Plugin access lasts only while the Compliance API is on. Once it is off, a `GET` request returns `400` unless the key also holds `read:plugins` or `read:org_audit`. A key with no organization of its own gets `404` in that state.